**Q: Two different structure predictors reproduced my designed pose, and the scrambled negatives scored badly. That's independent confirmation that the design binds, isn't it?**

The binder-gauntlet skill (anthropics/life-sciences repository) says it is not, on both counts. According to its limits language, co-folding models, which predict the binder and target together as a complex, share training data. Agreement between them is therefore correlated evidence, and two matching predictions should not be counted as two fully independent confirmations. As for your scrambles, the skill holds that controls "show the pipeline is not trivially fooled, not that designs bind". Your negatives failing is informative about the prediction protocol, but it leaves binding unproven. The skill lists affinity and kinetics among the measurements that must go to the lab regardless.